**Self-test: credentials and database settings in self-hosted Claude Managed Agents on Kubernetes**

**1. Your Claude API key appears under two variable names during the install. What are they?**
It begins as `UPSTREAM_KEY` in `secrets.env`, a temporary file protected with `chmod 600`. It ends as `ANTHROPIC_API_KEY` in the Secret `cma-server-upstream`, in the namespace `cma-server`. The server uses it for model calls, although another inference provider can be used instead.

**2. `secrets.env` is deleted once the Secrets exist. Is the database password lost?**
No. The Secret `cma-server-db` keeps it as `PGPASSWORD`.

**3. What does the PostgreSQL administrator run?**
The following SQL, with the generated password in place of `...`. The login role and the database share the name `cma_server`.

```sql
CREATE ROLE cma_server LOGIN PASSWORD '...';
GRANT cma_server TO CURRENT_USER;
CREATE DATABASE cma_server OWNER cma_server;
```

**4. The Secret `cma-server-keys` holds two values. Which one does a restored database depend on?**
It depends on `CMA_STORE__CREDENTIALS_ENCRYPTION_KEY`, which the server uses to encrypt the credentials that it stores. Print it and keep a copy outside the cluster. The other value is `CMA_SERVER__API_KEY`.

**5. Your database doesn't store passwords as SCRAM. What changes in `cma-server-values.yaml`, the values file for the server's Helm chart?**
Leave `require_auth` out of `database.url`:

```yaml
database:
  url: host=10.20.0.5 port=5432 user=cma_server dbname=cma_server sslmode=require
```

A database that stores SCRAM passwords keeps `require_auth=scram-sha-256` at the end of that string.

**6. What does a new install set for `earlierNames` and `environments`?**
It sets `earlierNames: false` and lists one environment with `name: default` and `namespace: cma`.